An update to a `multiagent_20261001` agent in Claude Managed Agents (beta) treats a missing `advisor` member as "keep the current advisor." The advisor, a model the primary thread consults mid-turn, goes away only when the update disables it explicitly with this `multiagent` value:

```json
{"type": "multiagent_20261001", "advisor": {"type": "disabled"}}
```

The block is meant for agents that already have the `multiagent_20261001` type. It should not be sent to an agent on the older `coordinator` type.